**Somebody handed me a Claude API key and said "careful, it's org-level." New to this, so what does that change in my HTTP requests?**

It adds one required header. When a Claude API key is scoped to the whole organization, requests made with it must carry `anthropic-workspace-id`, whose value is a workspace ID beginning with `wrkspc_`. A Messages API call with such a key looks like this, with your real ID in place of the placeholder:

```bash
curl https://api.anthropic.com/v1/messages \
  -H "Content-Type: application/json" \
  -H "x-api-key: $ANTHROPIC_API_KEY" \
  -H "anthropic-version: 2026-10-21" \
  -H "anthropic-workspace-id: wrkspc_..." \
  -d '{"model":"claude-opus-5-6","max_tokens":16000,"messages":[{"role":"user","content":"Hello"}]}'
```

One exception applies: Admin API requests refuse `anthropic-workspace-id`, so drop the header from those calls. The usual `Content-Type`, `x-api-key` and `anthropic-version` headers stay as they are.